**Q: My error handler switches on `error_code`, but some Claude Tag 400s for a bad reply mode don't have one. Is that normal?**

Yes. When the Claude Tag API (beta, Claude Enterprise organizations only) refuses a `reply_mode` value, the setting for how Claude takes part in a Slack channel, the presence of `error_code` depends on what else the request did.

If the refused request also set the channel up, its `error_code` is `slack_channel_set_up_settings_refused`. Otherwise, the `400` response has no `error_code`. Updating a channel that was already set up with an unknown mode type, for example, gives a `400` without one. Write the handler so that it treats the field as optional and still recognizes the `400` status.